Agent Skills through the API, which extend Claude with folders of instructions, scripts, and resources, are a stable feature. They have stable availability on four platforms: the Claude API, Claude Platform on AWS, Claude Models on Google Cloud (Anthropic managed), and Microsoft Foundry (hosted on Anthropic). Foundry support covers only Anthropic-hosted deployments and excludes the skill version download endpoint.